Sessions that run with telemetry off, sit behind an LLM gateway, or use Microsoft Foundry, Google Vertex AI or Amazon Bedrock can display what a Claude Code mod draws inside the VS Code extension's chat panel. This support came with Claude Code 2.1.304 on October 19, 2026, whose release notes called the capability mod drawing.